**I have `OTEL_EXPORTER_OTLP_ENDPOINT` set on my laptop, but since we moved to the Claude apps gateway my collector gets nothing from Claude Code. Where is the telemetry going?**

It goes to the gateway. In sessions signed in through `/login`, the Claude Code CLI sends its OpenTelemetry (OTLP/HTTP) exports to the Claude apps gateway rather than to a locally set `OTEL_EXPORTER_OTLP_ENDPOINT`. The exception is when a gateway policy names your collector as the endpoint.

From there, the gateway relays what it receives to the destinations configured in `telemetry.forward_to`. If a signal has no destination configured, the gateway accepts the export and discards it.